Among the causes of `invalid_grant` on a Sign in with Claude (beta) token refresh, two are things that the user does on claude.ai. One is unlinking the app, which users do in **Settings > Account** under **External apps you signed in to with Claude**. The other is clicking **Log out of all devices**. An expired or replaced refresh token produces the same error, so these two actions aren't the only explanations.